A labeled diagram with annotated parts is the primary visual model for geometric relationships when Claude scaffolds a math lesson for below-level students. For reasoning about equations and algebraic structure, the model is an equation balance model or a variable representation. Linear functions and proportional relationships get either a coordinate graph or a table of values. These matches between concept type and visual model appear under rule R4 in the math reference of `k12-lesson-differentiation`, the Anthropic skill that adapts an existing lesson into tiered versions.